A launch week can burn through the $200 USD of monthly Claude API credits that come with Claude Ultra well before the next billing cycle. Traffic keeps flowing if the linked Claude Console organization has a purchased balance, because requests move to purchased credits after the included ones run out. The same holds for Max and Team plans. The organization can buy credits, or enable auto-reload so that the purchased balance gets topped up. Both options are on the Console's Billing page at `platform.claude.com/spending/billing`.